**What is my server supposed to base a verdict on when labels come back `not_applicable`?**

On everything else in the frame. In Inference hooks, a Claude Enterprise feature whose file checks are in beta, `not_applicable` in `file.sensitivity_labels.type` means Anthropic doesn't read Microsoft Purview sensitivity labels from that kind of file, for example an image. The label result carries no information either way, so your AI security server chooses allow or deny from the file frame's other fields. If your organization sends file content, through the **Send file content** switch that's off by default, the server can use that as well.

Keep in mind that a person can cause this answer by putting a labeled file in a ZIP file.